**Decision guide: checking readiness for production agents, based on monday.com's lessons**

monday.com rebuilt its platform around Claude so that people and AI agents share the same workflows. Its team, writing through Anthropic's article of August 20, 2026, named five lessons for companies considering the same move: changing the mental model is harder than changing the technology, small teams are faster when everything shifts at once, trust matters to adoption as much as capability, infrastructure must match capability, and a rebuild should build on what already works. The trust and infrastructure lessons can be turned into questions.

**Are users prepared to let agents into real work?** monday's team ties product-market fit to user confidence and to users' preparedness to let agents into how work actually gets done.

**Are governance, permissions, transparency, and reliability in place?** In the team's view, these four determine whether agents move beyond pilot programs and into production.

**What will the agents be grounded in?** The team found that agents perform at a different level when they draw on live project data, team history, and structured workflows.

**Will the backend hold?** The team's position is that at enterprise scale it has to. monday.com addressed this by investing in monday DB alongside its agent layer, so that its data infrastructure could support the volume, speed, and complexity of agents operating across an organization.